**Q: My embedding-based tool search for Claude re-embeds every tool each time the app starts. Do I have to do that every session?**

No. The Claude Cookbook recipe "Tool search with embeddings" (November 24, 2025) recommends persisting the embeddings by caching them to disk. Doing so avoids recomputing them on every session and reduces startup time.

In this client-side Python pattern, embeddings are what match Claude's natural language `tool_search` queries to relevant tools, and your application is the one that computes them. Persistence is listed among the recipe's next steps for taking the implementation further, so caching to disk is something you add to the demo yourself.